**How can I tell whether I missed anything porting my project from `anthropic` 0.x to 1.x in Python?**

Begin with a compile pass over the code you changed, which must succeed. Replace `<scope>` with the directory or files that you upgraded:

```bash
python -m compileall -q <scope>
```

Next, run your type checker if the project has one configured, such as `pyright` or `mypy`. With 1.x installed it is an effective check, because nearly every call site you missed shows up as a type error. Run the test suite as well if it works without credentials. It also helps to repeat the searches you used to find affected code and make sure that each remaining hit has a reason, for example `httpx` use unrelated to the SDK.